**Q: How does the MCP Events extension get declared? Is there a top-level "events" capability I should set?**

Events is declared through MCP's Extension Negotiation mechanism. SEP-3415, the Events extension proposal (created 2026-10-05, status Final), uses the identifier `io.modelcontextprotocol/events`. That identifier appears as a key inside the `extensions` field of capabilities, and its value is the extension's settings object:

```json
{
  "extensions": {
    "io.modelcontextprotocol/events": {}
  }
}
```

Events lets a Model Context Protocol client subscribe to things that happen in an upstream system, such as a GitHub push or a PagerDuty incident. The extension is defined for protocol revision `2026-07-28` and later. SEP-3415 records the design as accepted, so check the current specification for changes made after finalization.